**Verifying a thinking block that is sent back to the API**

A thinking block that an application passes back to the Claude Messages API is checked for having been generated by Claude, and an opaque string attached to the block is what makes that verification possible. In a streaming response the string comes late, immediately ahead of the `content_block_stop` event for that block, so a client that collects it must keep reading until then. The value is the block's `signature`, carried by a delta of type `signature_delta`.